**`apiconnector_private_key` scopes**

`apiconnector_private_key` is the scope resource for the private key of an API Connector in Zoom's Conference Room Connector (CRC). The Zoom plugin's granular OAuth scopes reference keeps it apart from the `apiconnector` resource that covers the connector itself. It appears with two actions, `read` for getting the key and `update` for updating it:

```
crc:read:apiconnector_private_key:admin
crc:read:apiconnector_private_key:master
crc:update:apiconnector_private_key:admin
crc:update:apiconnector_private_key:master
```